**Knowing what failed, what passed and what to inspect**

After a brand check, a reviewer needs to know which files broke a rule, how many were clean, and which deserve a personal look. A finding might read: email-header-march.png, banner is #0052B3, guide says #004B9F, high confidence. Findings like this arrive grouped by violation type, followed by a compliant count (189 of 200 files in one example) and a brief "less certain" block. This is the result that Claude Opus 5.5 produces for a visual asset audit in Claude Cowork.